**Opus Plan Mode in Claude Code**

Opus Plan Mode is a setting that Claude Code 1.0.77 added to the `/model` command. With it selected, Claude Code runs Opus only in plan mode and runs Sonnet otherwise. The setting followed an earlier model change in the changelog, since Claude Code 1.0.69 had upgraded Opus to version 4.1.

```
/model
```